**FAQ: message threads for people who run a Claude Platform account**

Message threads let a Messages API client send only new messages on each turn while the server briefly keeps the conversation. They are in beta and need the header `message-threads-2026-08-12`.

*Where do they run?* On the Claude API, Claude Platform on AWS, Claude Models on Google Cloud (Anthropic managed), and Claude in Microsoft Foundry.

*Will the bill or the throughput limits move?* No. Pricing and rate limits are the same with a thread as without one.

*Can any organization use them?* No. An organization with HIPAA readiness enabled is not supported, and neither is one with Inference hooks turned on.

*Are they eligible for zero data retention (ZDR)?* They are not. Using threads has no effect on the organization's use of other features that are ZDR eligible.

*Where does a thread live, and for how long?* It lives in memory, encrypted under a server-managed key. The API never writes it to durable storage and deletes it at most 1 hour after it was last used.

*What is inside one?* A thread has three parts: the conversation that the API sends to the model, the `system` and `tools` from the create request (the first request of the thread), and a fingerprint of the fixed fields, against which later requests are checked.

*Does it keep copies of files?* No. Files are held by reference, so each file that the conversation uses has to remain available for as long as the thread is in use.

*Can an administrator list threads, inspect one, or remove one early?* No API exists for listing, reading, or deleting a thread.